**Q: I've been automating our Anthropic org setup for a while, and I assume I can attach a workspace to a federation rule with my Admin API key. Right?**

No, that key will not work here. The Claude API's Add Federation Rule Workspace endpoint, one of the beta organization endpoints, does not accept Admin API keys. It needs an OAuth access token that has the `org:admin` scope. The request is a `POST`, with the rule's ID in the path:

```
POST /v1/organizations/federation_rules/{federation_rule_id}/workspaces
```

To obtain a suitable token, either run `ant auth login --scope org:admin` or use a workload identity federation (WIF) rule. Replace `{federation_rule_id}` with the ID of the rule that should receive the workspace.